**Late-result messages and user approval**

A late-result message is the `user` message in which an application delivers output from async tool calls on the Claude API, meaning slow custom tool calls that were first answered with a running result. When it follows a response that ended Claude's turn, it has the `user` role, yet it must not be counted as the user's approval of a risky call such as a deploy or a payment. Claude's response to it can call tools or end the turn again. Approvals and checks belong in the application's own code.